A security vendor serves Claude to customers through a log analysis product. It has two projects this quarter: bringing employees' prompts under the customers' safeguards, and applying to Anthropic's Cyber Verification Program. Different people own the two projects, and both assume the work is independent.

The projects can interact. Staff get Enterprise Frontier Safeguards (EFS), which is in beta on Claude Platform, through an internal organization, a separate organization for employees that is linked to the one carrying customers' traffic. Linking can rule out some Cyber Verification Program access levels.

A company that plans to apply for one of those access levels should ask its Anthropic account team first, before linking. The order matters because the link between the two organizations can't be undone, so the vendor could not unlink later to reverse the step.